What should an admin do after trying and failing to disable Anthropic's Compliance API? The inability can be by design, as in Claude Console organizations that have Enterprise Frontier Safeguards. Whenever an organization can't turn the API off, the next step is to ask Anthropic, either through the organization's Anthropic account team or through Anthropic support (https://support.claude.com).